The dcf-model skill in the model-builder plugin of Anthropic's financial-services repository computes cost of equity with the capital asset pricing model (CAPM):

```
Cost of Equity = Risk-Free Rate + Beta × Equity Risk Premium
```

Claude takes the current 10-year Treasury yield as the risk-free rate. Beta is the stock's 5-year monthly beta measured against a market index. The equity risk premium is 5.0-6.0%, a range the skill describes as the market standard. The result feeds into the weighted average cost of capital (WACC).